A travel itinerary builder runs on Claude Sonnet 4.6 with a fixed reasoning allowance in each call. Its maintainer plans to upgrade models and wants the request code ready beforehand.

The code uses extended thinking, a deprecated setting that Claude 4.7 and later models reject with a 400 error. Moving to adaptive thinking, the recommended alternative, takes three steps on a model that accepts it: remove `budget_tokens`, set the `thinking` type to `"adaptive"`, and pick an effort level. In the Python SDK the argument changes like this:

```python
# Before
thinking={"type": "enabled", "budget_tokens": 10000}

# After
thinking={"type": "adaptive"}
```

The effort level, chosen separately, becomes the control for depth and cost. Some behavior differs after the move, so the maintainer should check the itineraries produced under the new setting.